`claude_chat_deletion_failed` is an activity type in the Claude Compliance API activity feed, which is read with `GET /v1/compliance/activities`. The response object for it is `ClaudeChatDeletionFailed`. It records that a request to delete a Claude.ai chat conversation failed. The string field `claude_chat_id` identifies the conversation that the deletion targeted, with a value such as "claude_chat_01HX...". Like other activities in the feed, it also has an `actor` field and optional `id`, `created_at`, `organization_id` and `organization_uuid` fields.

```json
{
  "type": "claude_chat_deletion_failed",
  "claude_chat_id": "claude_chat_01HX..."
}
```

The example shows only two of the activity's fields.